Sections 1 and 2 of `FDA-Clinical-Protocol-Template.md`, the protocol template in the clinical-trial-protocol skill of Anthropic's anthropics/healthcare repository, each have three subsections. Section 1, Protocol Summary, contains 1.1 Synopsis, 1.2 Schema and 1.3 Schedule of Activities (SoA). Section 2, Introduction, contains 2.1 Study Rationale, 2.2 Background and 2.3 Risk/Benefit Assessment. The last of these is divided into 2.3.1 Known Potential Risks, 2.3.2 Known Potential Benefits, and 2.3.3 Assessment of Potential Risks and Benefits.